**Case study: one online shop, two assistants, two kinds of loop**

An online bicycle shop runs two Claude assistants on Amazon Bedrock, and its developers chose a different tool-use design for each.

The first assistant answers stock questions on claude-haiku-4-5-20251001. Its tools look up inventory and delivery times, and nobody needs to approve such a lookup. The team used the SDK tool runner, a beta feature that handles the agentic loop (the back-and-forth of tool calls and results), error wrapping, and type safety. Otherwise the developers would have written their own handling for tool calls, tool results and conversation management.

The second assistant issues refunds on claude-opus-4-8. A shop manager approves every refund before it happens, and the team writes its own log line for each one. Human-in-the-loop approval and custom logging both point to the manual loop, as does conditional execution, so this assistant keeps hand-written loop code.

Model support did not drive the split. Both models are among the Claude 4-generation models the runner supports, alongside claude-opus-4-7, claude-opus-4-6, claude-opus-4-5-20251101 and claude-sonnet-4-6. The deciding factor was how much control the application needed over tool execution.

Hosting did not decide it either. Amazon Bedrock offers the runner in beta, and so do Amazon Bedrock (bedrock-runtime), Claude Platform on AWS, the Claude API, Microsoft Foundry, and Claude Models on Google Cloud in its Anthropic managed and Google managed forms.